**How Claude decides whether to load a skill**

During a conversation, Claude makes a choice about whether a given skill, a playbook for a specific workflow, should be loaded and used in full. The decision rests on two pieces of information that Claude looks over before anything else: what the skill is called and what it does. Both appear at the top of the skill's SKILL.md instruction file.